**Making a plugin policy failure break the build**

A team that wants its CI job to fail when a marketplace plugin fails policy review, or when an entry could not be reviewed at all, has to opt in. The switch is the input `fail-on-findings: true`. Left at its default of `false`, the results are only reported, as `::warning` annotations plus a table in the step summary, and nothing is blocked. This opt-in design belongs to scan-plugins, the Claude-based scanning action in the anthropics/claude-plugins-community repository.